The `modernize-verify` command of Claude Code's code-modernization plugin keeps JUnit-style XML wherever the test runner can write it: Maven's `target/surefire-reports`, `pytest --junitxml=<file>`, `dotnet test --logger "junit;LogFilePath=<file>"` or `trx`, `jest-junit`, and `gotestsum --junitfile <file>`. The raw output is saved in every case, with `$system` being the system under verification:

```
<test command> 2>&1 | tee analysis/$system/equivalence/<suite>.test-output.txt
```

Only the XML lists each test, so only the XML can show that a business rule's test ran. A raw log gives counts.